**Using an organization's SSH setup in Code sessions**

Kerberos sign-in, `ssh_config` options, and the rest of an organization's SSH setup began to apply by default to Code sessions on macOS and Linux in Claude Desktop v2.110.0. The 2026-09-15 release achieved this for third-party (3P) deployments by making the OpenSSH `ssh` program on the device the default carrier of SSH connections. Administrators who want to stay on the SSH library built into the app can give the value `builtin` to the beta setting `sshTransport`.